**Trying a new system prompt on a single session**

A team wants to compare system prompts by running a single session of a saved agent with different wording. In Claude Managed Agents (beta), that decision has to be made up front: updating the session afterward leaves its system prompt, model and skills untouched. The mechanism is an agent configuration override, supplied in the request that creates the session. The same timing governs the `inference_geo` pin in the model configuration. Either fix it when saving the agent, or set or clear it for just this session through a `model` override at creation.